Mention detection in the Claude Code Discord plugin decides when the bot fires in channels where `requireMention: true` is set. Any one of three things counts: a structured `@botname` mention typed through Discord's autocomplete, a reply to one of the bot's recent messages, or a match against any regular expression in `mentionPatterns`. The patterns allow a nickname trigger, as in this example:

```
/discord:access set mentionPatterns '["^hey claude\\b", "\\bassistant\\b"]'
```